A data-platform developer wants a final check on a change where one service emits records and another reads them, but he doesn't want the checker altering code along the way. The verifier agent in Harness Loop by Thinh Le, a Claude marketplace plugin, fits that requirement, because its listing describes it as read-only. It owns stage 5, verify, the last of the plugin's five stages. It is used after review and also per slice as slices land. The verifier cross-reads every seam from producer and consumer in the same pass, so his emitting service and his reading service are examined together, and it runs the project's recorded checks. He uses it as each slice lands and again after the reviewer agent, the stage 4 owner, has reviewed the change set.